Answers, charts and artifacts from live data can be obtained by asking a question in natural language, and an agent can be shipped for a whole team to use. ClickHouse Cloud's Claude Marketplace listing groups these abilities under the heading "Agentic Analytics" and ties them to ClickHouse Agents, a feature that is built into the database service and powered by Claude.